The initial charter of the MCP Scientific Computing Interest Group was dated 2026-08-24, according to the charter's changelog. It named Cory Kinney, whose GitHub handle is @corykinney, as Facilitator for the initial term. The group is a Model Context Protocol (MCP) community group that explores use cases in scientific and engineering workflows.